# Code review: moving a `count_tokens` script to Claude Platform on AWS

**Change under review.** A shell script counted tokens for Claude Opus 5.5 on Amazon Bedrock. The author moved it to Claude Platform on AWS by changing only the host name:

```bash
curl https://aws-external-anthropic.$AWS_REGION.api.aws/anthropic/v1/messages/count_tokens \
    -H 'Content-Type: application/json' \
    -H 'anthropic-version: 2026-10-21' \
    --aws-sigv4 "aws:amz:$AWS_REGION:bedrock-mantle" \
    --user "$AWS_ACCESS_KEY_ID:$AWS_SECRET_ACCESS_KEY" \
    -H "x-amz-security-token: $AWS_SESSION_TOKEN" \
    -d '{"messages": [{"content": "Hello, world", "role": "user"}], "model": "anthropic.claude-opus-5-5"}'
```

Both platforms use AWS SigV4 request signing, so the two calls look alike. Four Bedrock details still need to change.

**Comment 1: path.** `/anthropic/v1/messages/count_tokens` is Bedrock's path. On Claude Platform on AWS the path is `/v1/messages/count_tokens`.

**Comment 2: signing name.** The `--aws-sigv4` value still ends in `bedrock-mantle`. On each platform the signing name matches the first part of the host, so here it becomes `aws-external-anthropic`.

**Comment 3: workspace header.** The Claude Platform on AWS call adds `anthropic-workspace-id`, which the Bedrock call does not send.

**Comment 4: model ID.** The `anthropic.` prefix belongs to Amazon Bedrock. Claude Platform on AWS takes the plain `claude-opus-5-5`, the same ID as the Claude API.

The `anthropic-version: 2026-10-21` header, the `--user` credentials and the `x-amz-security-token` header can stay as they are.

**Suggested version:**

```bash
curl https://aws-external-anthropic.$AWS_REGION.api.aws/v1/messages/count_tokens \
    -H 'Content-Type: application/json' \
    -H 'anthropic-version: 2026-10-21' \
    --aws-sigv4 "aws:amz:$AWS_REGION:aws-external-anthropic" \
    --user "$AWS_ACCESS_KEY_ID:$AWS_SECRET_ACCESS_KEY" \
    -H "x-amz-security-token: $AWS_SESSION_TOKEN" \
    -H "anthropic-workspace-id: $ANTHROPIC_AWS_WORKSPACE_ID" \
    -d '{"messages": [{"content": "Hello, world", "role": "user"}], "model": "claude-opus-5-5"}'
```